Besides failure reasons, the Claude Console's **Authentication events** tab lets you view the claims of a JWT-SVID, the SPIFFE identity token that Idira Secure Workload Access issues and that Workload Identity Federation exchanges for an Anthropic access token. It serves as the fallback when Python can't run where the workload runs, which rules out decoding the token with py-spiffe. Make a test call to the Claude API, then read the claims on the tab.